To make an author's own plugin catalog available in Claude Code, you give Claude Code the repository that holds it. Such a catalog is a third-party marketplace, and Anthropic doesn't review those, so begin by reading "Plugin security and trust". After that, type the following in a Claude Code session, with the repository's owner and name in place of the placeholders:

```
/plugin marketplace add <owner>/<repo>
```